Proofs that take many steps are the daily load of a formal-verification assistant for chip designers, which runs on Claude Mythos 5.2. An engineer wants the model to get a second opinion midway through a proof, and asks whether an Opus model could give it.

On the Claude API, the advisor tool (beta, header `advisor-tool-2026-03-01`) lets the working model, the executor, consult an advisor model mid-generation. Claude Mythos 5.2 and Claude Fable 5.2, both meant for demanding reasoning and long-horizon agentic work, accept just two advisors when they execute: `claude-mythos-5-2` and `claude-fable-5-2`. Opus models and earlier Mythos or Fable versions are out, and an invalid pair gets a `400 invalid_request_error`.

With `claude-mythos-5-2` in the Messages API request's top-level `model`, this Python tool definition is valid:

```python
tools = [
    {
        "type": "advisor_20260301",
        "name": "advisor",
        "model": "claude-fable-5-2",
    }
]
```